Panorama uses Claude in Amazon Bedrock to bring together data that schools keep in multiple disconnected systems. According to Anthropic's case study on the K-12 education company, that data is integrated into unified student profiles. Panorama also delivers secure processing, which protects the sensitive student information involved in the work.